**Q: I'm new to the Zoom plugin for Claude and I'm putting Zoom meetings into an Unreal Engine project. Where do I even begin reading?**

Open `references/unreal.md` in the plugin's Meeting SDK skill. The Zoom plugin, a Claude plugin for planning, building and debugging Zoom integrations, lives in the `partner-built/zoom-plugin` directory of Anthropic's `knowledge-work-plugins` GitHub repository, and the file's full path is:

```
partner-built/zoom-plugin/skills/meeting-sdk/references/unreal.md
```

That file is short. It is titled "Meeting SDK (Unreal) Pointers" and describes itself as a "Stable pointer for Unreal Meeting SDK wrapper questions." Under "Start here" it gives one link, `../unreal/SKILL.md`, a path relative to the `references` folder. Read that skill file first.